# Decision guide: does your PHP or Ruby code need changes for Claude API version 2026-10-21?

Use these questions to check enum handling in the Claude PHP SDK, two removed constants in the Ruby SDK, and license records for both.

**PHP: do you only pass enum cases in?** Leave those calls alone. In v1, `with()` and setters such as `withAllowedCallers()` go on accepting a case or its value, and the outgoing JSON is identical.

**PHP: do you only inspect objects built from responses?** The enum change does not touch them.

**PHP: do you read back a property you set and compare it with a case?** Edit the comparison. Where older versions preserved the case, v1 saves its value, as the declared property types say. A comparison with the case itself now comes out false without throwing.

```php
$tool = CodeExecutionTool20250825::with(allowedCallers: [AllowedCaller::DIRECT]);

// False in v1
in_array(AllowedCaller::DIRECT, $tool->allowedCallers, true);

// Use this
in_array(AllowedCaller::DIRECT->value, $tool->allowedCallers, true);
```

**Ruby: do you reference a `DEFAULT_VERSION` constant on a platform client?** Remove the reference. The Ruby SDK release for `2026-10-21` drops both `Anthropic::VertexClient::DEFAULT_VERSION` and `Anthropic::BedrockClient::DEFAULT_VERSION`.

**Either language: do you keep a record of dependency licenses?** Change the entry to the Apache License, Version 2.0. It applies from the first SDK versions that use `2026-10-21`, while older versions stay under the MIT License. The relicensing requires no edits to code.